**Our workspace limits Claude's search to channels it's in. Doesn't the strictest value always win, so no channel can loosen that?**

No, the most specific value wins. For Claude Tag's **Channels Claude can search** setting, Claude uses the Slack channel's own value first, then the workspace's, then the value on the **Slack** page, which stays **All public channels** until someone changes it. Workspace and channel pages also offer **Inherit**, which takes the value from the level above.

An override can loosen as well as tighten. Set one channel to **All public channels**, and workspace search there covers public channels across the workspace even though the workspace itself is on **Only channels Claude is in**. An Owner of the Claude organization makes these changes.